**`closed` egress mode: remaining ways for data to leave a sandbox**

`closed` is the `egress.mode` value that limits sandbox pods in self-hosted Claude Managed Agents on Kubernetes to your servers and the dispatcher, with no DNS server. It does not stop every outbound flow of data. Code in the sandbox that carries its own key or token for your server, for instance, can store data on that server. Two tasks come before agents do real work: confirm that pings are blocked, and keep the sandboxes away from cluster DNS.